**Choosing an eval for a single-loop migration: the support-desk example**

The support-desk example in Anthropic's single-agent-loop-kit repository is a support app in which a router delegates to specialist subagents such as `orders`, `shipping` and `diagnostics`. Its as-tool example run produced a plan, `examples/support-desk/example-run/as-tool/plan/PLAN.md`, with an audit date of 2026-10-09. The plan had two existing evals to choose from.

The first was `evals/golden.jsonl`, run with `evals/run_eval.py`. At the time it held 17 tasks, each sent end to end through `app.new_conversation` and graded on the backend's action log and on what the customer was told. Tags marked each subagent's slice, and t13 to t17 were break checks. The person directing the session asked to reuse the eval already there, so task completion on this file became the main metric.

The second was `evals/routing_accuracy.jsonl`, which has 8 inputs, no runner, and records which subagent the router picks first. The plan left it alone and did not compare designs with it, on the grounds that a single loop has no route to grade.

Two checks then tested whether the chosen eval was adequate. One looked at chains, the sequences of subagents seen in production. Running `chain_coverage.py --exclude router` showed that all nine chains had a task. Task t12 graded both ends of `diagnostics -> orders -> shipping`: the error code from diagnostics, and the October 6 ETA, which only shipping has and which needs the tracking id from orders to survive the handoff.

The other check was a break map, a table naming the tasks that would notice each kind of break. It has seven rows: dropped handoff, lost rule, shortcut, wrong pick, unwanted write, lost thread and unhappy path. Wherever "none" appears, there is a gap to raise.